Claude Code 2.1.283 improved startup and first-request latency in several ways. `claude -p` and Claude Code Remote no longer load the interactive UI. The auto-mode classifier's rules and the Artifact tool load on first use instead of at launch. The first request reuses the preconnected API connection.

```
claude -p
```